An engineer at a recipe-planning startup is adding a way for grocery-chain customers to pay for the Claude usage that the app generates for them. She is about to attach a new header to every Claude API call in the codebase, just in case. The feature she is using is Linked billing, in which a customer's Claude organization approves an app and pays for the usage. It is in beta on the Claude API, and its beta header value is:

```
user-profiles-billing-2026-10-01
```

Adding it everywhere is unnecessary. The header is required only on requests that send `billing_policy`. She can add `user-profiles-billing-2026-10-01` in the code path that sets `billing_policy` and leave calls without `billing_policy` as they are.